Samuel manages a backend group. He wants a ceiling on the effort level developers can run in Claude Code, whichever provider they use. One of his engineers, Lucía, has a different wish: she moves between models and wants each to keep its own preferences.

For Samuel, the key is `maxEffortLevel`. It caps the effort level for every model or per model, on every provider.

For Lucía, the key is `modelSettings`. It keeps a saved effort level or a saved auto-compact window per model, and it can also cap the effort of one model.

Claude Code accepts both keys in any settings file: user (`~/.claude/settings.json`), project (`.claude/settings.json`), local (`.claude/settings.local.json`), or managed settings deployed by the organization. Samuel asks for his cap to go in managed settings, while Lucía keeps her per-model values in her user file.